**Am I right that the correction skill in Telegram Posts Skills - Automations.app is only for fixing mistakes in something already posted?**

No, its scope is wider than that. The skill, telegram-correction-status-update, does prepare correction posts, but it also covers delay notices, cancellations, incident updates and clarifications, for either a Telegram channel or a Telegram group. The plugin's Claude marketplace listing says these posts are prepared with accurate chronology, uncertainty, clear action and evidence. If an event slips or an incident is still unfolding, the same skill applies, and the post is meant to get the order of events right and convey what is still uncertain.